The `anthropic` package is Anthropic's Python SDK, and it covers Claude Managed Agents. One pip command installs it:

```bash
pip install anthropic
```

The Managed Agents create calls sit under the client's `beta` namespace. `client.beta.environments.create` makes an environment, `client.beta.agents.create` makes an agent (the reusable object holding the model, system prompt and tools), and `client.beta.sessions.create` makes a session that references an existing agent and an environment. The `client` in those calls comes from the same package:

```python
import anthropic

client = anthropic.Anthropic()
```